# Memo to a new teammate: prompt caching when `thread` is set

Welcome aboard. Our support bot runs on message threads, the Claude Messages API beta (header `message-threads-2026-08-12`) that holds a conversation on the server so that follow-up requests, called continue requests, carry only new messages. A thread caches nothing on its own, so caching is still our job, and four rules shape how we do it.

First, we send a top-level `cache_control` on every request, both the create request that opens the thread and each continue request. It is one of the thread's fixed fields, so keep it the same throughout. The API attaches it to the last cacheable block in that request's `messages`, which is how each turn gets cached.

Second, don't file a bug when a fresh chat shows no caching. Nothing is cached until the full conversation, measured together with `system` and `tools`, reaches the minimum cacheable length.

Third, count breakpoints before adding one. A request with `thread` may carry 4 `cache_control` breakpoints at most. The top-level one takes a slot. Breakpoints that the create request put on `system` and `tools` take slots again on every continue request, even though continue requests don't send those fields. A fifth breakpoint returns a 400 with `thread_unsupported_request`. Once a breakpoint has been sent on a thread, you cannot move it or take it back.

Fourth, clean up on replay. A replay is a new create request built from our own copy of the conversation, used when the thread can't be continued. If you placed breakpoints on message blocks by hand, strip them from the earlier messages and keep one on the last block.